**Treating a skipped suggestion as a decision**

Someone who was shown a community skill and did not install it has seen the suggestion and decided against it, so repeating it serves no purpose. Following that logic, Anthropic's claude-for-legal repository has Claude record dismissals in `references/surfaced.json` and avoid bringing up any given skill a second time. The instruction is the frequency limit of related-skills-surfacer, the skill in the legal-builder-hub plugin that suggests community legal skills related to recent work.